**I added web search to my Claude API request, and now I sometimes get a stop reason called `pause_turn`. I assumed that meant a failure, so I've been throwing the response away and starting over. Is that right?**

No, keep the response. Web search is a server tool, and requests to the Claude API that use server tools can come back with `pause_turn` as their `stop_reason`. The turn has been paused, and you can pick it up again. To do that, make another Messages API request and include the paused response in it exactly as you received it, with no edits. Add a check for `pause_turn` wherever your code inspects `stop_reason`, and have that branch pass the paused response back as-is.